**Third request after a mixed tool turn: what goes in `messages`?**

*The user asks a follow-up. Earlier there was a turn using web fetch and my own tool, which took two responses. Can I keep just the final one?*

Keep all of it, in the order it happened. The Claude API treats this like any other tool-use exchange, so after the original user message your history has three entries:

1. An `assistant` message with the first response, including its `server_tool_use` and `tool_use` blocks.
2. A `user` message with your `tool_result` blocks.
3. Another `assistant` message with the continuation.

The new question goes after those. The first response matters because the continuation doesn't repeat the `server_tool_use` block, so that call appears nowhere else in the history.